**Q: My manager asked me to keep our Claude Managed Agents spend low. The agent just summarizes one file per run. Turn on dynamic workflows or not?**

Leave them off, for two separate reasons. The job is simple, and you have been asked to hold cost down; either one is enough. Dynamic workflows exist for work that splits across multiple agents or has many pieces, and each agent taking part in a workflow run consumes tokens.

So don't add this setting to the config:

```
multiagent: {type: "multiagent_20261001", workflows: {type: "enabled"}}
```

Revisit the decision if the job grows into something like reviewing hundreds of documents and the cost constraint has eased. At that point you would also give the session a budget.